Reporting "done" just because no more events arrive is a bug in a Rust program that drives a Claude Managed Agents (beta) session. The flow of events can stop before the agent has completed its turn, in two ways: the stream simply ends, or a read fails. What marks the end is an idle status whose stop reason is something other than `requires_action`, or a terminated status. Without one of those, open the stream again and catch up from the history. Both early exits surface at the same call:

```rust
let next = stream.try_next().await; // an error, or no event, can come mid-turn
```